**Two of our automation jobs changed the same Workspace's storage setting at about the same moment through the Claude API, and one got `storage_changed_concurrently`. I assume its change was still applied and the error is only a warning?**

It was not applied. Among the Claude API's beta External Storage errors, `storage_changed_concurrently` is returned with HTTP status 409 when another request changed the storage setting while this one was running. The request that received the error left the setting as it is.

The remedy has two steps. Read the Workspace first, so that you see the setting's current state. Then send the request again if you still want the change.